# Test plan: staging an invoice-processing agent on Claude Sonnet 5.6

This plan covers an agent that runs on Claude Sonnet 5.5 today. It streams its responses, uses strict tools (tools whose calls are held to a schema) and relies on context editing.

**Test 1: Effort sweep.** The current requests don't set an effort level, so they run at `high` on Claude Sonnet 5.5. The same requests run at `medium` on Claude Sonnet 5.6. Run the invoice set once with the default, once with `high` set explicitly, and at further levels. Compare results on our own invoices, because one level name doesn't produce the same amount of thinking on both models.

**Test 2: Streaming gap.** Send a long reconciliation task with `display: "summarized"`. Claude Sonnet 5.5 streams each thinking summary while it reasons. Claude Sonnet 5.6 holds each summary until the reasoning is finished, then streams the rest of the response. The API raises no error for this. *Pass:* the client shows progress during the wait and doesn't time out.

**Test 3: Full toolset.** The agent's tools are split into groups because Claude Sonnet 5.5 accepts 20 strict tools in a request. Claude Sonnet 5.6 has higher schema complexity limits and accepts 256. In a new conversation, send all 45 of our strict tools together. *Pass:* the request is accepted.

**Test 4: Cleared results.** Context editing is a beta feature that can clear old tool results. Run a session long enough for clearing to occur, then ask for a total from an early invoice. Claude Sonnet 5.5 gets advance warning of the clearing, and Claude Sonnet 5.6 gets none. *Pass:* the agent saved the total before the result was cleared.